**Where to block nested sessions on MDM or bootstrap-configured devices**

A block on nested sessions belongs in the place where devices get their Claude Desktop on third-party (3P) configuration. If that is an MDM profile, edit the profile, and if it is a bootstrap server, edit what the server returns. Either way, the change puts `mcp__ccd_session__start_session` and `mcp__ccd_session__hand_off_to_session` in `disabledBuiltinTools`. Claude then can't start a nested session in Code, meaning a separate session for a task, even when a user asks for one.